Two hours into migrating an authentication interface across three packages, Aisha notices that Claude Code no longer follows a naming decision they agreed on in the first few messages. Her workaround has been to repeat those early decisions every so often.

The likely cause is compaction. A long cross-package session in Claude Code compacts its context as it goes, and conversation history may not survive that step. A decision that lived only in the chat can be lost.

A plan file holds up where history may not. If Aisha begins the migration in plan mode, Claude writes the plan to a file, and Claude Code re-injects that file after each compaction. She should settle the naming rule and the order of packages during planning so they are part of the written plan before editing begins.